At month end, a fund accountant spends days chasing figures that do not match between two reports, and she wonders whether any large financial firm has handed that tracing work to AI. Morgan Stanley is one such firm, according to an article dated Dec 18, 2026 on Anthropic's Claude enterprise announcements page. Titled "Morgan Stanley works with Claude to investigate financial differences and help fund administration", the article said that Morgan Stanley worked with Anthropic to create agents. Those agents do two things: they trace information and they investigate exceptions. Her problem of mismatched figures corresponds to the financial differences that Morgan Stanley investigates with Claude. As for the effect on people in roles like hers, the article said that the agents gave finance and fund specialists more time for work that requires their judgment.